**An unexpected create request in your logs**

A full-conversation create request appears right after a `thread_not_found` error, though your code never issued it, and older `cache_control` breakpoints are gone from it. On Claude API message threads (beta), that is a single automatic replay. Check its contents if you enforce a schema: a response that ended with `schema_enforcement_failed` can be included, although replays are supposed to exclude it. The component that sends this request by itself is the SDK thread helper.